**Next Token Prediction as the foundation of Discernment**

Next Token Prediction is the foundation of Discernment in the 4D framework used by Claude Academy. The term Next Token Prediction describes how generative AI writes answers word by word based on what tends to follow what. Its link to Discernment is practical: once a person knows that the output was generated in this way, they know exactly what kind of scrutiny to apply to it.